High-quality code generation combined with a grasp of design intent and aesthetics was the requirement a design platform set when comparing AI models. The model that met it, in the words of product manager Alex Mullans, "consistently delivers the right combination of speed, accuracy, and understanding user intent." Mullans was speaking of Claude, and the company was Figma, which he said evaluates various models on a regular basis. The account appears in Anthropic's Figma case study.